**We have analysts who only read Safety Cases and a lead who also answers them. How do their bucket permissions differ?**

With Enterprise Frontier Safeguards (EFS, in beta), your own team reviews Safety Cases, and in a Cloud Storage bucket that takes two kinds of access inside your organization's folder.

To review, everyone needs to list and read the files under five folders:

- `transcripts/`
- `review-cases/`
- `review-summaries/`
- `review-notices/`
- `review-responses/`

To respond, the lead also needs to create files under `review-responses/`. Keep both grants narrow: limit read access to those five folders, and limit create access to `review-responses/`. You grant this access yourself in Google Cloud IAM.